**Design guidance for charts and dashboards in Claude Code**

Help with designing a chart or a dashboard, including a runnable validator for checking a color palette, became part of Claude Code on July 1, 2026. Both the guidance and the validator were delivered together as a single skill in version 2.1.198. A user who needs them reaches for the `/dataviz` skill.